Ingrid is planning to stop hosting the agent loop behind her bike-rental assistant, and she wonders whether she can also switch off the small server holding her function that counts available bikes. She has been searching for somewhere to upload that code.

She should keep the server. With Claude Managed Agents (beta), Anthropic runs the loop, but a custom tool's function still executes in her own process. The part that changes is dispatch, meaning who calls the function. The Claude Agent SDK invoked her `@tool` function automatically, as it does for `tool()` in TypeScript. After the migration she declares the tool on the agent as `{"type": "custom", ...}`, watches the session's events for `agent.custom_tool_use`, runs the function herself, and replies with a `user.custom_tool_result` event. Teams on Amazon Bedrock should read Claude Managed Agents for Amazon Bedrock first, because parts of the migration differ there.